**Progress log, feature checklist and script reference**

The progress log is a memory file that tracks what has been done and what comes next in a software project. It is one of three items in the multisession software development pattern for the Claude API's memory tool. The feature checklist defines the scope of work, and a reference points to any startup or initialization script that the project needs. All three are created by the initializer session, the first agent session, before any substantive work starts.